**How do I remove a credential from a Claude Tag Bundle through the API, and can I get it back afterwards?**

Use the Delete Bundle Credential endpoint, a beta method in the organization Claude Tag part of the Claude API:

```
DELETE /v1/organizations/claude_tag/bundles/{bundle_id}/credentials/{credential_id}
```

Put the Bundle's identifier in `bundle_id` and the credential's identifier in `credential_id`. The call removes two things: the credential itself and the access to hosts that the credential gave. As for getting it back, you can't. A deletion cannot be undone, so confirm that both identifiers point at the credential you mean to remove before you send the request.